**`session_id` and `thread_id` in Archive Session Thread (Amazon Bedrock)**

`session_id` and `thread_id` are the two path parameters of Archive Session Thread, a beta Claude Managed Agents endpoint on Amazon Bedrock. Both are strings. `session_id` is the unique identifier of the session that the thread belongs to, and `thread_id` is the unique identifier of the thread that should be archived. They fill the placeholders in the URL:

```
POST /anthropic/v1/sessions/{session_id}/threads/{thread_id}/archive
```